**How Claude Code reads an HTTP hook's response status**

An HTTP hook (`type: "http"`) POSTs event data to an endpoint, and Claude Code checks the response status along with the JSON body. With a 2xx status, the endpoint blocks a tool call by returning the appropriate `hookSpecificOutput` fields in the body. With any other status, or when the request fails, Claude Code reports a non-blocking error and lets the action continue, unless the hook is one whose failure blocks the action. Setting `onFailure: "block"` on the hook makes a failed endpoint block the action.